**Q: Our agents call MCP servers, and we want the option to roll back if 0.20.0 doesn't work out. We run self-hosted Claude Managed Agents 0.16.0. What should we set?**

Keep the old cap on stored MCP results for now by setting `mcp.max_result_bytes` to `102400`, which is 100 KiB.

```yaml
mcp:
  max_result_bytes: 102400
```

This applies to upgrades from 0.16.0 or earlier. The danger shows up after a rollback, when a result bigger than 100 KiB can permanently end the session it belongs to.

Drop the setting when two things are true: you're certain that you're staying on 0.20.0, and your servers have the memory to handle results as large as 8 MiB.